Every week, a property manager named Aisha fills in the same kinds of online forms for the buildings she looks after. She already talks the work through with Claude on her computer and would rather not jump between windows to do the clicking and typing herself.

Claude in Chrome handles this. It is included as a connector in the Claude desktop app, a connector being a feature that lets Claude work with a tool, and it is ready to use once enabled.

Aisha turns it on in any conversation. With it on, Claude can navigate, click, and fill forms in her browser from the desktop app, and she can start the task without switching windows. It has to be enabled first, because being included in the app is not the same as being on.